**Q: AWS trust setup for Claude Code GitHub Actions on Bedrock: exact values?**

In your AWS account, add a GitHub OpenID Connect (OIDC) identity provider with provider URL `https://token.actions.githubusercontent.com` and audience `sts.amazonaws.com`. Next, create an IAM role that is trusted by that provider as a web identity, and attach a scoped Bedrock invocation policy to it. Limit the role's trust policy to your repository with a subject condition such as `repo:your-org/your-repo:*`, substituting your own organization and repository names. Finally, note the role's ARN and store it as the repository secret `AWS_ROLE_TO_ASSUME`. With this trust in place, each workflow run authenticates with the token GitHub issues to it and gets short-lived AWS credentials for Amazon Bedrock.